Kwame is connecting his architecture firm to a remote project-tracking server and hopes to skip filling in an app registration form.

Claude Desktop on 3P (third-party) can register an OAuth client on its own through dynamic client registration, mode `dcr`. In the `managedMcpServers` entry, he writes `"oauth": true`:

```json
{
  "name": "projects",
  "transport": "http",
  "url": "https://projects.example.com/mcp",
  "oauth": true
}
```

Writing `{"mode": "dcr"}` as the value means the same thing, and that object takes no other member. If Kwame later wants automatic registration with scopes of his choice, he can't add them beside `"mode": "dcr"`. He writes an `oauth` object that sets any of `scope`, `appendOfflineAccess` and `additionalRedirectReferrerHosts`, and nothing else.